**No name, no screen size, no beta header**

Three things a developer might expect to send when enabling desktop control on the Claude API are absent from the current request shape. The tool entry has no `name`, it states no display width or height, and the request carries no beta header because the feature is GA. What remains is one `tools` entry, the computer toolset for computer use, identified by its type:

```json
{"tools": [{"type": "computer_toolset_20260801"}]}
```